The learning-output-style plugin works through a SessionStart hook that injects additional context into every session. That context instructs Claude to adopt an interactive teaching approach in which the user actively takes part in writing key parts of the code. After installation, this Anthropic plugin activates automatically at the start of every session, and no additional configuration is needed.